**Nobody edited the chat, yet its prefix changed**

Users in mid-session did nothing unusual, but their next requests carry a reworded prompt or a different tool list because new code went out. For Claude models with preserved thinking, that deployment changed conversations in progress and can invalidate their thinking. A patch meant to stop history edits can have the same effect. Reserve the new `system` and `tools` for conversations that start afterward on the Claude API. Safety is the exception: deliver a safety-driven instruction by appending a system message, and a safety-driven tool withdrawal by appending a `tool_removal` block, which needs a beta header.